# Timeline: Comcast's authentication finding with Claude Mythos Preview

This sequence follows Anthropic's account of October 6, 2026. Comcast is a global media and technology company.

**1. Access.** Earlier in 2026, Anthropic launched Project Glasswing, a limited access program meant to give defenders of the world's critical infrastructure a head start on securing their codebases. Participants, Comcast among them, applied Claude Mythos models to the systems they defend.

**2. Assessment.** Comcast used Claude Mythos Preview in an assessment of 258 business-critical systems and approximately 170 million lines of code.

**3. Discovery.** The model identified a critical authentication vulnerability in a public-facing platform, one that could have allowed an attacker to bypass authentication controls. The cause was not one defective component. Multiple systems and assumptions that appeared correct under independent review produced the gap when they interacted. Claude Mythos Preview held context across code, configuration and application behavior instead of evaluating files or components in isolation.

**4. Validation.** Comcast engineers checked the finding against the running application and confirmed that the underlying issue could be reached in practice.

**5. Repair.** The team traced the root cause and implemented remediation. The issue was remediated before any evidence of exploitation was observed.

**6. Verification.** The engineers verified that the vulnerability had not been exploited before it was fixed.

**7. Looking back.** Noopur Davis, EVP, Chief Information Security and Product Privacy Officer at Comcast, said, "Early access probably accelerated our understanding of the security capabilities of frontier AI models by about a year." Davis also expressed appreciation for the community Anthropic built around the program, which allows participants to share lessons learned.